`items.multiagent.coordinator.agents` is the list of agents that a coordinator may spawn as session threads, as returned by the `anthropic_beta_agents` data source in the Anthropic Terraform provider. Its nested schema defines two read-only attributes, `advisor` and `agent`:

```text
items.multiagent.coordinator.agents
  advisor (Attributes)
    model (String)
  agent (Attributes)
    id (String)
    version (Number)
```

Under `advisor`, the `model` string is the advisor model id. Under `agent`, there is an `id` string and a numeric `version`.